A developer at a logistics company runs an order-lookup assistant on the beta tool runner in the Anthropic TypeScript SDK. This is the `BetaToolRunner` object that `anthropic.beta.messages.toolRunner()` returns, and it executes tools as the model calls them. For her debug log she keeps her own counter of messages and a separate variable holding the model name, and the counter drifts whenever other code adds messages to the history.

She can delete both variables. `BetaToolRunner.params` exposes the runner's current conversation parameters, so the log can read the values from the runner itself:

```ts
for await (const message of runner) {
  console.log('Current model:', runner.params.model);
  console.log('Message count:', runner.params.messages.length);
}
```

The property is read-only, so it serves for inspection and not for edits. To add messages to the conversation history she calls `runner.pushMessages()`.